# Decision guide: which call to use in the Zoom plugin's lifecycle code

The partner-built Zoom plugin in anthropics/knowledge-work-plugins offers a `MeetingManager` example class, constructed with an access token, alongside standalone Node.js functions. Match the need to the call.

**A new meeting at a fixed time.** Use `createScheduledMeeting(topic, startTime, duration = 60)`. It sends `type: 2` with `join_before_host: false`, `waiting_room: true` and `auto_recording: 'cloud'`.

**A different start.** Use `updateMeetingTime`, which changes `start_time` and nothing else.

**Meetings still ahead.** Use `getUpcomingMeetings`, which lists all meetings and keeps those whose `start_time` is later than now.

**Every scheduled meeting.** Use the standalone `listAllMeetings(accessToken, userId = 'me')`. It loops over `GET /v2/users/${userId}/meetings` with `type: 'scheduled'` and `page_size: 300`, concatenates `data.meetings`, resends `next_page_token`, and ends once that token is empty.

**A cancellation with notice.** Use `cancelMeeting`, which deletes with a `schedule_for_reminder: true` option intended to send a cancellation email.

**One occurrence of a recurring meeting.** Use the standalone `deleteMeeting(accessToken, meetingId, options)` with `options.occurrenceId`, which becomes the `occurrence_id` query parameter. Its other option, `options.scheduleForReminder`, becomes `schedule_for_reminder`, the parameter that sends the cancellation email. The function issues a Bearer-authenticated DELETE to `https://api.zoom.us/v2/meetings/{meetingId}` and returns `response.status === 204`, since success is 204 No Content.

The example's own usage runs the class methods in order:

```javascript
const manager = new MeetingManager(accessToken);

const meeting = await manager.createScheduledMeeting(
  'Team Standup',
  '2025-03-15T10:00:00Z',
  30
);

await manager.updateMeetingTime(meeting.id, '2025-03-15T14:00:00Z');

const upcoming = await manager.getUpcomingMeetings();
console.log(`${upcoming.length} upcoming meetings`);

await manager.cancelMeeting(meeting.id);
```